**Architecture decision record: advisor settings are frozen per conversation**

*Context.* Our support bot calls Claude Sonnet 5.6 through the Claude API with the advisor tool (beta `advisor-tool-2026-03-01`), which lets the model consult a second model during a request. Product asked for a toggle that turns the advisor off or picks another advisor model while a chat is open.

*Constraints.* Three actions count as an edit to `tools`: removing the advisor, changing its `model`, and changing its `caching`. Such an edit invalidates the thinking blocks that the conversation history already holds. A history-editing check rejects the request with a 400 wherever it is enforced, and on Claude Sonnet 5.6 it is enforced for every account, as it is on Claude Opus 5.6, Claude Fable 5.2 and Claude Mythos 5.2. A separate rule covers pending advisor calls: after `pause_turn`, or with `tool_use` in the same turn, a request that lacks the advisor tool returns a 400.

*Option considered.* Setting `thinking.block_binding.prefix_mismatch_behavior` to `"drop_block"`, under the beta `thinking-binding-controls-2026-08-01`, avoids the 400 for invalidated thinking blocks. One request is not enough, though. The value has to be on the request that makes the edit and on all requests after it, so every worker would need to know that a given conversation was edited.

*Decision.* We follow the recommended pattern. The advisor definition, `caching` included, is chosen once when a conversation starts and is stored with it. Changes and removals apply only to new conversations.

*Consequences.* The toggle takes effect on the user's next chat. Open chats keep sending the tool definition that they started with.